**Design note: one job per channel for Claude Tag**

**Context.** Our team is adding Claude to its channels through Claude Tag and wants Claude to reply without being @-mentioned where that helps. One proposal was a single general channel for everything.

**Decision.** We will keep one kind of work in each channel and connect the tools that fit it.

**Reasoning.** What Claude knows in a channel comes from that channel's history, from the instructions and memory saved in it, and from its connected tools. A single-purpose channel therefore lets Claude learn its job well and act as that channel's specialist.

**Planned channels and the untagged replies expected in each:**

- **Support and feedback.** Claude answers incoming questions from the channel's knowledge base, so the asker gets an immediate answer with no wait for someone to tag Claude.
- **Policy reference.** A question such as "what's the onboarding process?" is answered from the policy doc.
- **Project.** Claude locates earlier decisions when someone asks about them and explains how they bear on other work, which speeds up the conversation.
- **Incidents.** Claude reads the reports coming in, notices a pattern among them, and flags it for the team.

**Handling noise.** Should untagged replies crowd a channel, our first response is narrower guidance rather than switching replies off. For the project channel, the message would be:

```
@Claude answer questions about our decisions and the work we're doing. Skip scheduling.
```

Guidance of this kind works through the channel's notes and refines what Claude responds to.